**I assumed the ext-apps SDK would infer my tool's result type inside the widget. Why doesn't TypeScript know `createdAt` is a number?**

The `@modelcontextprotocol/ext-apps` SDK types the `structuredContent` of the `toolresult` event as `Record<string, unknown>`, so your server's shape isn't carried over to the MCP App widget. `structuredContent` is the typed JSON payload slot of an MCP tool result, and the widget should cast it to whatever your server returns. For a cart tool that sends items plus a `createdAt` and `seq` election key:

```ts
type CartResult = { items?: string[]; createdAt?: number; seq?: number };
let items: string[] = [];

app.addEventListener("toolresult", (params) => {
  const sc = params.structuredContent as CartResult | undefined;
  if (sc?.items) items = sc.items;
});
```

Here `app` is your `App` instance. The optional fields and the `| undefined` keep you checking for missing values before using them.